**Q: I'm new to computer use and just want to try the computer-use-best-practices agent from anthropics/claude-quickstarts on my everyday laptop. What could go wrong?**

The quickstart's README strongly discourages running the agent outside a virtual machine. Once it starts, the agent has full control of your mouse, keyboard and screen. The README says there are no safeguards against three things in particular: the agent taking screenshots that contain sensitive information and uploading them to the API, deleting or overwriting important data, and opening and operating any application on your machine. All three risks apply to whatever is on the computer where the agent runs. The README's instruction is to run the agent inside a disposable macOS VM instead.